An engineer on a legal-drafting product loads his `ant` CLI login into the shell and launches a Python SDK script against the Claude API. The requests still go out under an old API key that his shell startup file exports.

Precedence explains it. `ant auth print-credentials --env` sets `ANTHROPIC_AUTH_TOKEN`, the variable holding the login's OAuth token. When `ANTHROPIC_API_KEY` is set as well, the key beats the token. The fix is to clear the key before evaluating the output:

```sh
unset ANTHROPIC_API_KEY
set -a; eval "$(ant auth print-credentials --env)"; set +a
python my_script.py
```

With the key gone, the SDK picks up `ANTHROPIC_AUTH_TOKEN`. The `set -a` and `set +a` pair is there because the output has no `export`, and the Python child process needs the variables exported.